The local session endpoints of Anthropic's Compliance API return sessions that users run on their own machines or in Claude add-ins. They cover Cowork, Claude Code, and other such sessions, on the condition that the user was signed in with a Claude Enterprise account. Calls are authenticated with a Compliance Access Key that carries the `read:compliance_user_data` scope, the same key and scope used for the chat, message, and file endpoints.